Rule R5, titled "Required pedagogical infrastructure," belongs to the English language arts reference of Anthropic's `k12-lesson-differentiation` skill, which adapts a lesson into below, at and above tiers. It lists four elements that every differentiated lesson must include, with none optional: a formative check to gauge readiness, an anchor activity for early finishers, flexible-grouping language about tier assignments, and per-level notes on misconceptions or common errors.